**Settings > Readiness** is the path to the Readiness page in the Claude for Government tenant admin portal. A tenant administrator normally works through the page once, during initial setup of the deployment. After that, the cue to come back is a notification dot on the **Settings** menu, which signals that a required step is unfinished.